Devon wrapped the tool calls in his recipe-planning bot in `try`/`catch` and considered failures handled. Then a tool broke, the `catch` never ran, and the bot passed the output on as a success.

In a TypeScript Model Context Protocol (MCP) client, a tool call can fail in two ways, and only one of them throws:

- If the tool itself fails, `callTool` returns normally with a result whose `isError` is set.
- If the server rejects the call, or the result doesn't match the tool's output schema, `callTool` throws a `ProtocolError`.

The TypeScript client in the MCP tutorial "Build an MCP client" (docs version 2026-07-28) covers both. It uses `is_error: result.isError === true` for returned results and `is_error: true` for a caught `ProtocolError`. Either way, Claude receives a failed `tool_result` block and can correct itself and try again. Other errors, such as a timeout, end the query.